Priyanka studies architecture and researches buildings in cities far from where she lives. She uses Claude Free in her browser and would rather her web searches not take her own whereabouts into account.

The privacy dashboard is the place to change this. Users of Claude's consumer products, such as Claude Free, Pro and Max, can disable the use of location data to enhance product features like web search from there. That use is the optional one, in which Claude may take the IP address and determine a city/region-level location.

The setting has a limit. Anthropic still uses the IP address and other signals to infer a country/region-level location for platform security and anti-abuse, and that use cannot be toggled off. For the mobile app and the browser extension, Claude's location access is managed at the device level.